**Surely one line banning the cream background is enough? I want each page my tool generates with Claude Opus 4.8 to look different from the last.**

That line probably won't get you there. The default design style of Claude Opus 4.8 (cream background, serif display type, terracotta/amber accent) is persistent. When the prompt offers only a generic instruction, such as "don't use cream" or "make it clean and minimal", the model tends to settle on a different fixed palette. You may lose the cream, but the pages are still likely to resemble one another.

For a specific new look, describe a concrete alternative in detail. For real variety, ask Claude Opus 4.8 to propose several visual directions before it builds.